Adaptive thinking (`thinking: {"type": "adaptive"}`) is the Claude API mode in which Claude determines when and how much to think. It accepts forced tool use, meaning a request that requires a tool call, although certain models are exceptions and do not accept it. On a model that does accept it, the forced call skips thinking. The response opens directly with the tool call and contains no `thinking` block.